A newsletter-digest app lets its agent follow links in the emails it summarizes. One user noticed that two subscriptions had stopped arriving: the agent had fetched the unsubscribe URLs, and those sites acted on the fetch alone.

The agent ran in Claude Managed Agents (beta) with `unrestricted` networking, the environment mode that opens nearly every internet host. That mode allows writing as well as reading. Through the `bash` tool an agent can send any request: post data, submit forms, call APIs, and run scripts that change data on external sites. On some sites, merely fetching a URL changes data.

The agent also acts on the developer's behalf, so it can violate a site's terms of service or create accounts and records there. Where the sites can be listed, `limited` networking reduces the risk. Otherwise, consider setting the `bash` permission policy to `always_ask` or `auto`.